**Design note: what stays inside and what leaves a Claude Code self-hosted environment**

Self-hosted environments (public beta, Team and Enterprise plans) execute Claude Code cloud sessions on runners, which are programs on hosts in your network. This note describes the boundaries of that design.

*Connection direction.* Anthropic never connects into your network. Queue polling, each session's event stream and, by default, model inference travel as outbound HTTPS to `api.anthropic.com`, and there is a short list of additional hosts that sessions can reach. Internal services, including an internal git host, are reached from within your network.

*Model inference.* The Anthropic API is the default. A runner can instead be configured to send model requests to Amazon Bedrock or Google Cloud's Agent Platform, but session content goes to Anthropic under either arrangement. That configuration has a cost: server-managed settings and organization policies from claude.ai don't reach the sessions on such a runner.

*Separation of code.* One runner can execute several sessions together, up to its configured capacity, yet it serves a single owner at a time. The lock is taken when the runner claims its first session, which keeps checked-out code from mixing between owners.

*Credentials.* The recommended addition is a self-hosted Agent Proxy, which runs in your network and adds saved credentials to sessions' requests. Use one by default unless its limits rule it out. The proxy is itself in public beta, needs Claude Tag, and sends request details to Anthropic. It is also the only route by which Claude can use Claude Tag bundles in Claude Tag sessions that run in a self-hosted environment.